A principal investigator running a small device study wonders whether he needs a standalone document for site checks or can keep everything in the protocol. The NIH/FDA clinical trial protocol template shipped with the clinical-trial-protocol skill in Anthropic's healthcare repository permits either choice, but the content required is the same. A separate clinical monitoring plan (CMP) should describe in detail who will conduct the monitoring, at what frequency it will be done, at what level of detail it will be performed, and how monitoring reports will be distributed. If he decides against a separate CMP, the template instructs him to include all of those details in Section 10.1.7, Clinical Monitoring, of the protocol itself. Skipping the CMP therefore moves the detailed description into the protocol rather than removing it.